**Questions and answers: handing work to the unified Claude**

On September 16, 2026, Anthropic announced a single Claude that combines chat with Claude Cowork, the space it had built for bigger work. These answers cover delegation and control.

*Does Claude act without permission?*
Its default is to ask before taking an action. A user can turn on a setting under which Claude keeps going and checks in only when something needs a closer look. Anthropic states that the user keeps the final say.

*What sort of task can be handed over?*
Senior economist Andrew Keller, quoted in Anthropic's announcement, described legal research. He said he could have Claude open his legal research database, pull and read all the cases, work out which other cases he might need, download them, and put them in a folder for his personal review.

*How does a user follow and steer a longer job?*
Anthropic's illustrative weekly-report scenario shows a user checking progress from a phone while travelling to the office. A doc and a matching set of slides come out of the same conversation, and the user leaves a comment for Claude on one slide.

*Can a task repeat?*
In that scenario the user schedules the report for every Monday, and Claude then begins it unprompted.

*Do existing habits have to change?*
Anthropic said they do not. People who mainly chat can continue as usual, and Cowork users find their chats, projects, artifacts, connectors, and skills where they left them.